A new data analyst starts on Monday at a regional logistics firm. Tomás, the engineering lead, has her email address and wants her brought into the firm's organization on Anthropic's Claude API through a programmatic call.

The operation for this is Create Invite, part of the Invites resource in the Claude API's organization endpoints. It invites a user to join the organization by email, which suits Tomás because an address is what he has. The call is a POST to the invites path:

```
POST /v1/organizations/invites
```

The method matters here. A GET request to the same path is List Invites, which returns the organization's invites and invites nobody. Create Invite also has no `{invite_id}` in its path; that placeholder appears only in Get Invite and Delete Invite, the operations that act on one existing invite.